A research assistant built on Claude might finish collecting material and, before drafting begins, want the long back-and-forth reduced to a summary. The app knows when that boundary is reached, so the app should be the one to trigger it. It sends one extra request, gets a summary rather than an answer, and resumes from there. On the Claude API this pattern is called on-demand compaction: the request carries the `compaction` parameter and the beta header `compact-2026-09-04`.